**What the eligibility lookup and the profile attestation have in common**

Fetching Anthropic's latest eligibility list and attesting that a customer is on it are separate beta calls for a platform offering Enterprise Frontier Safeguards (EFS) on Amazon Bedrock, yet they connect in two ways. The ID starting with `elst_` that `client.beta.user_profiles.eligibility_lists.list` returns is passed onward as `eligibility_list_id` to `client.beta.user_profiles.create`. Both Python calls also name the same policy, once as an argument and once as a dictionary key. That policy is `efs_edc_20261119`:

```python
# arguments to eligibility_lists.list
dict(policy="efs_edc_20261119", limit=1)

# value of policy_attestations in user_profiles.create
{
    "efs_edc_20261119": {
        "type": "list",
        "eligibility_list_id": "elst_011CZkZEw1jJdr7oATSiWoB2",
    },
}
```